**`"ttl": "1h"` in the Claude tab of Claude Desktop on 3P**

`"ttl": "1h"` is the cache lifetime that the main conversation's prompt caching breakpoints ask for in the Claude tab of Claude Desktop on 3P (third-party). It requests one hour. An exception exists in Claude Desktop 19.28495.1 or later: a run that a scheduled task's schedule starts can ask for five minutes for the conversation. Even in such a run, the tools and the system prompt still ask for an hour.